The `authorization` header is one of the OpenAI headers that the Claude API handles with full support in its OpenAI SDK compatibility layer, the feature for calling Claude models from an official OpenAI SDK. What changes is the credential: the OpenAI key is replaced with a Developer API key from the Claude Console. A personal or service account key scoped to the organization also needs the `anthropic-workspace-id` header on every request, which can be set as a default header on the client.